`Stale connection — reloaded rotated mTLS client material` is a Claude Code debug log line that confirms a rotated mTLS (mutual TLS) client certificate and key were picked up. To see it, start the session with debug logging and look through the log:

```bash
claude --debug
```

Claude Code doesn't write the line when it picks up the rotation while applying settings, so its absence alone doesn't mean the rotation failed.